Sola Security connects to the Claude Compliance API to bring Claude Enterprise activity, user access, and conversation data into Sola's AI-powered security platform. Security teams can query their Claude environment there in plain language and correlate it with identity tools. They can also surface governance risks such as overprivileged users and orphaned accounts.